**Review checklist for a draft Ideal Customer Profile**

An Ideal Customer Profile describes the customers a business should look for more of. The guide for the lead-finder skill in Anthropic's Small Business plugin sets limits on what one may contain, and a draft can be checked against them.

- **Every dimension separates the best from the worst.** The method compares the top and bottom quartiles, the highest and lowest quarters of customers by value. A dimension belongs only where the two really differ. If both are evenly spread across industries, Claude is told to say that industry is not part of the profile. Such dimensions make a profile look thorough and make the search worse.

- **The owner can act on every criterion.** "Companies with strong internal culture" is the guide's example of something that is not a targeting criterion.

- **There are no more than five criteria.** Each added filter shrinks the result set geometrically. The guide says five is usually enough to find look-alikes and eight finds nobody.

- **The basis is stated honestly.** With fewer than about ten customers there is no statistical pattern yet. Claude is told to say so and to build the profile from the owner's judgment, without presenting a hunch as analysis.

- **The owner has seen it.** In the guide's illustrative example, an HVAC contractor reads the profile and caps customer size, because property managers with more than about 15 buildings go to the big regional firms. The guide values that correction above the entire enrichment step and notes that it only comes out when the profile is shown back.